**What a resumed cloud session keeps**

Suppose you come back to a Claude Code cloud session and its Anthropic-hosted environment has expired, so you reopen it. Or suppose it ran on your organization's self-hosted infrastructure, the runner released it during an idle period, and you now send it a message. Neither interruption resets one setting: Claude Code resumes the session in the permission mode it was in beforehand.